The `limit` parameter, written `Limit` in C# and Go, controls how many items fit on one page of a Claude Tag API list. Its default is 20, and a value outside 1–100 returns `400` on every list. It is not a cap on the total for the SDK's auto-paginating iterator or the `ant` CLI, since both request further pages for you. With cURL or the CLI's `--format raw`, you request each page yourself. The API is in beta, for Claude Enterprise organizations only.